**Outbound allowlist for a browser toolset container**

The outbound allowlist in a container's egress policy names the hosts that the browser may connect to. With the browser toolset, in beta in Anthropic's Python and TypeScript SDKs, it should cover the hosts that Claude's task needs and no others. Some rule systems match IP addresses and not hostnames. In that case, resolve the hostnames you allow at the moment the container starts, and write the rules against the resulting addresses.